**Q: I pay for Claude Pro through the iPhone app and I've never had an invoice from Anthropic. Did something break?**

Nothing is broken. Anthropic issues invoices for Claude Pro, Max, and Ultra plans only when the plan was purchased on the web. A subscription bought through Claude for iOS is billed directly by the Apple App Store, and one bought through Claude for Android is billed directly by Google Play. In both cases Anthropic doesn't issue the invoice at all. Since you subscribed on your iPhone, look for your receipts in your Apple App Store account. An Android subscriber would check their Google Play account instead.